**Neoleukin-2/15 and the 3MZW affibody as controls**

Neoleukin-2/15 and an affibody are the format-matched negative controls in the binder-gauntlet PD-L1 reference panel, part of the anthropics/life-sciences repository. Neoleukin-2/15 is a published de novo miniprotein that binds another human receptor, and its sequence is cut from the Neoleukin-2/15 chain of PDB 6DG6. The affibody is directed against another receptor as well, and it comes from the affibody chain of PDB 3MZW.